**Q: Is it true that Anthropic itself uses Intercom's Fin for customer support?**

It is. According to Anthropic's case study on Intercom, Anthropic chose Fin, Intercom's Claude-powered AI agent, as its own customer service AI agent. The relationship therefore runs both ways: Intercom builds Fin on Claude, and Anthropic is a Fin customer. The case study presents that choice as the strongest validation of Intercom's approach. It also quotes Mike Krieger, identified there as Chief Product Officer at Anthropic, calling the Intercom linkup his "favorite kind of partnership" because it is based on "experimentation and evaluation."